Listing the values that each job's container needs, the developer of a board-game rules assistant writes down three names and marks all of them "provided automatically." One of those marks is wrong.

In self-hosted Claude Managed Agents (beta, header `managed-agents-2026-04-01`), `ant beta:worker poll` claims work items from the environment's queue and can call a script given with `--on-work` for each one. The three variables on the list divide like this:

| Variable | Meaning | Who sets it |
| --- | --- | --- |
| `ANTHROPIC_WORK_ID` | The claimed work item | The poller |
| `ANTHROPIC_SESSION_ID` | The session that the work item represents | The poller |
| `ANTHROPIC_WORK_SECRET` | The work item's secret for its session | You |

The two identifiers are in the script's environment when it starts. The secret is not, because the poller never sets it. Forwarding `ANTHROPIC_WORK_SECRET` to the container is the developer's own job.